**Stepping out of a chat with a command still pending**

Halfway through testing an agent that tallies warehouse stock counts, a developer sees a command stall because old test conversations occupy all the capacity. The terminal set up for the `ant` CLI is filled by the chat, and the developer worries that closing it will lose the pending command.

Leaving is safe. In self-hosted Claude Managed Agents, pressing Ctrl+C exits the chat while the session keeps running. On the Docker Compose stack, which is for development, the tool call is waiting for one of 10 workers, each of which runs one session's sandbox container at a time.

Press Ctrl+C, archive each unused session, and reconnect, with the session's ID still in `SESSION_ID`:

```bash
ant beta:sessions archive --session-id <session-id>
ant beta:sessions connect "$SESSION_ID"
```

The stalled tool call finishes once a worker takes the session.